# `paths` or `document_ids`: two ways to name a file for upload

Claude's browser use tool (`browser_toolset_20260801`) has an optional member, `file_upload`, which is off until `configs` enables it. It fills an `<input type="file">` element directly and so avoids the native file chooser, which is less reliable to drive. The call needs the element's identity, so its `target` must be a reference such as `ref_12` and can't be a coordinate. The files are named by `paths`, by `document_ids`, or by both at once, and at least one is required.

| | `paths` | `document_ids` |
| --- | --- | --- |
| What the values are | File paths on the executor's filesystem | Identifiers of files the application staged for the browser |
| Deployment it fits | The executor can read the application's files directly | The executor can't read them directly |
| Limit to enforce | A dedicated, allowlisted upload directory | Only files staged for this task |

The executor is the code that runs browser calls. Its condition for using `paths` is the same one under which a download's `path` gets populated. With `document_ids`, the application decides what each identifier means.

A call that uses `paths` looks like this:

```json
{
  "type": "tool_use",
  "id": "toolu_01N7gVzFEfZjLjgsYwnrPgrF",
  "name": "file_upload",
  "toolset_name": "browser",
  "input": {
    "target": { "type": "ref", "ref": "ref_12" },
    "paths": ["/home/user/uploads/summary.pdf"],
    "tab_id": "tab-2"
  }
}
```

The path in such a call is written while Claude has untrusted page content in view. Without restrictions, a hostile page could direct any file readable by the executor to a site it controls. The member should therefore stay disabled until the executor resolves every path, symlinks and `..` segments included, and rejects whatever falls outside an upload directory holding only files meant for the task. Identifier lookups need equally tight scoping.